**`create_sdk_mcp_server()`**

`create_sdk_mcp_server()` is the function in the Python Claude Agent SDK that bundles `@tool`-decorated functions into one server object. That object is the value placed in the `mcp_servers` option of `ClaudeAgentOptions`, under a server name. In the agent-sdk-workshop guided demo the call sits at the bottom of `tools.py`, and the bundle of research tools is registered like this:

```python
mcp_servers={"research": research_server},
```